# How long can one call take? Computing a time budget for the Anthropic TypeScript SDK

Suppose a job scheduler allows five minutes per task, and each task makes one non-streaming `client.messages.create()` call through `@anthropic-ai/sdk`.

**Defaults.** Requests time out after 10 minutes, and `timeout` applies to each attempt, not to the call as a whole. Timeouts are among the errors that the SDK retries, together with connection errors, 408 Request Timeout, 409 Conflict, 429 Too Many Requests and 5xx server errors. Two retries are the default, which makes three attempts. If all three time out, 3 × 10 = 30 minutes pass, plus the pauses between attempts.

**A shorter timeout.** The option takes milliseconds:

```typescript
const client = new Anthropic({ timeout: 60 * 1000 });
```

Three attempts now consume at most 3 minutes. The pauses remain variable, since the SDK waits as long as a `retry-after` header says, or otherwise uses a short exponential backoff. A response may also override the status-based decision: an `x-should-retry` header of `true` or `false` takes precedence over the status code.

**Fewer attempts.** `maxRetries` (default 2) is accepted by the client and by individual requests. For one slow call, a longer limit with no retry fits the budget at 2 minutes:

```typescript
await client.messages.create(
  {
    max_tokens: 1024,
    messages: [{ role: "user", content: "Hello, Claude" }],
    model: "claude-opus-5-6"
  },
  { timeout: 120 * 1000, maxRetries: 0 }
);
```

Raising it to `{ maxRetries: 5 }` with a 60-second timeout would allow six attempts, or 6 minutes, which overruns the slot.

**When time runs out.** After the final attempt times out, the SDK throws `APIConnectionTimeoutError`, a subclass of `APIConnectionError`. Note one side effect: setting `timeout` at all disables the SDK's check that refuses long non-streaming requests.